Two teachers at the same elementary school are looking at similarly named Claude Academy courses. One is a first-year teacher who wants to get better at using AI herself. The other chairs the technology committee and has volunteered to teach the rest of the staff.

They need different courses from the Claude for K-12 collection. The first-year teacher fits "AI Fluency for pK–12 educators," which builds an educator's own practical AI fluency in 10 lessons and 1 quiz over about 3 hours. The committee chair fits "AI Fluency for pK-12 Train the Trainer," 4 lessons in about 45 minutes, which prepares educators to lead training for colleagues and supplies a ready-to-run workshop kit. Both courses are based on the 4D Framework.